Fallback setup in `/claude-api migrate`, the `claude-api` Agent Skill's model migration subcommand, adds code that retries refused requests. The retry uses server-side fallback (typically `fallbacks: "default"`), the SDK middleware, or a fallback credit. It is added for these target models:

- Claude Fable 5.2, Claude Fable 5.1 and Claude Fable 5
- Claude Opus 5.6, Claude Opus 5.5 and Claude Opus 5
- Claude Sonnet 5.6 and Claude Sonnet 5.5